Home brewers send a Go chat service everything from "what temperature for ale yeast?" to a full recipe that keeps finishing too sweet. The developer has been measuring message length to guess which questions deserve careful reasoning, and the guess is often wrong.

Adaptive thinking hands that judgment to the model: Claude decides dynamically when to think and how much. It is the recommended mode for Claude 4.6+ models. With the Anthropic Go SDK and Claude Sonnet 5.6:

```go
adaptive := anthropic.ThinkingConfigAdaptiveParam{Display: anthropic.ThinkingConfigAdaptiveDisplaySummarized}
params := anthropic.MessageNewParams{
    Model:     "claude-sonnet-5-6",
    MaxTokens: 16000,
    Thinking:  anthropic.ThinkingConfigParamUnion{OfAdaptive: &adaptive},
    Messages: []anthropic.MessageParam{
        anthropic.NewUserMessage(anthropic.NewTextBlock("Why does my stout finish sweet?")),
    },
}
```

The developer still steers cost versus quality by combining this with the `effort` parameter, which is `Effort` under `OutputConfig` in Go and defaults to `medium` on Claude Sonnet 5.6.